**Q: My impression is that Windsor.ai for Organic Traffic is just a Google Search Console viewer for Claude. Correct?**

No, its scope is wider than Search Console. The plugin's Claude marketplace listing says it also reports Google Analytics 4 (GA4) sessions, engagement and key events that come from organic search and from AI assistants, organized by landing page. It brings in Bing search performance from Bing Webmaster Tools as well. For keyword rankings and backlinks, the listing names third-party SEO tools including Semrush, Ahrefs and SE Ranking. All of this data reaches Claude through Windsor.ai.